# Decision guide: one workflow, or ultracode for the whole session?

Claude Code's dynamic workflows are scripts that orchestrate many subagents in the background. They are available on all paid plans (Pro users enable them in `/config`), with Anthropic API access, and on Amazon Bedrock, Google Cloud's Agent Platform, and Microsoft Foundry. There are two ways to have Claude write one, plus the option of running one that already exists.

| Your situation | What to do |
| :- | :- |
| One task needs a workflow | Ask in the prompt, with the keyword `ultracode` or words such as "use a workflow" |
| Every substantive task in the session should be planned as a workflow | Run `/effort ultracode` |
| A suitable command exists | Run it: the bundled `/deep-research`, or a workflow you saved |

**Asking per prompt** leaves the session's effort level unchanged and applies to that single task. It grants no extra authority: the agents' tool calls get the session's normal permission checks and sandboxing.

**Turning on ultracode** hands the decision to Claude. Ultracode is a setting for automatic workflow orchestration that works at whichever effort level the session runs at, and Claude plans workflows without waiting to be asked. `/effort ultracode` lasts for the current session only. The `ultracode` setting makes every session start with it on.

Cost is the trade-off. With ultracode on, one request can expand into several workflows in sequence, such as one to understand the code, one to change it, and one to verify the change. Each request then uses more tokens and takes longer than it would without a workflow. On a subscription plan those tokens count against your usage limits, so you reach a session or weekly limit sooner. When you return to routine work, run:

```text
/effort ultracode off
```